An order of magnitude can separate the possible meanings of a "12-month cap" on liability. Five readings are possible: total fees ever paid, fees under the current order form, fees over the last 12 months of usage, fees payable in the current 12-month period, and fees paid in the 12 months before the claim. That list comes from saas-msa-review, a skill in Anthropic's claude-for-legal repository, which has Claude reproduce the contract's exact language. For unclear wording it supplies this flag: "Cap base is ambiguous — `[the quoted language]` — could mean [X] or [Y]. Confirm before signing."